The company card on file for a consultancy's Claude Team plan is about to expire. The bookkeeper, who holds the Admin role, cannot update it or view the latest invoice, and she has also been asked to add a seat for a new analyst. Her role explains the problem. On Claude Team and Enterprise plans, Owners and the Primary Owner can view and pay invoices and add or modify billing methods, while Users and Admins cannot. An Owner or the Primary Owner can handle the card, or can change her role to Owner so that she manages billing herself. The extra seat is a separate matter. Only the Primary Owner can provision new seats, so even as an Owner she must send that request to the Primary Owner.